# Design note: one request, three tools, different streaming modes

Our assistant sends streaming requests to the Claude API with three user-defined tools: `write_report`, `lookup_order` and `book_slot`. Fine-grained tool streaming, which sends a tool's input without server-side buffering or JSON validation, is chosen tool by tool, so each one gets its own decision.

**How it is switched on.** Two things are required: the request has streaming enabled, and the tool definition sets `eager_input_streaming` to `true`.

**What each value means.** The field is optional, and its effect interacts with the `fine-grained-tool-streaming-2025-05-14` beta header, which the field replaces.

| `eager_input_streaming` | No beta header | Beta header sent |
|---|---|---|
| `true` | Fine-grained | Fine-grained |
| omitted | Buffered | Fine-grained |
| `false` | Buffered | Buffered |

Buffered means standard streaming: the API holds and validates each parameter value before streaming it back.

**Decisions.**

- `write_report` takes a long document, so it gets `true`. Its handler must cope with partial or invalid JSON.
- `lookup_order` should stay buffered. Leaving the field out is enough while no request sends the header. We write an explicit `false` anyway, because `false` holds even if some caller adds the header.
- `book_slot` is a strict tool. Its input can come in larger parts, or all at once at the end of the call, and turning fine-grained streaming on does not prevent that. The interface therefore cannot count on a smooth live preview for it. We run it only when the stop reason is `tool_use`.

**Header policy.** New code does not send the beta header and relies on the per-tool field alone.